**Why the Tunnels API token stays recoverable after a Helm install**

A values file with no token in it does not mean the cluster holds no copy of the token. When MCP Tunnels, the private beta feature linking Claude to private-network MCP servers, is installed with Helm, the release history records the Tunnels API token in `sh.helm.release.v1.*` Secrets. By default, Kubernetes Secrets have no encryption at rest, so the token remains retrievable until revocation. This happens even with the documented way of supplying it, `--set api.token`, which only keeps the value out of `values.yaml`. Revoking the token when installation finishes closes that exposure.